An internal request form at a fitness-coaching company has a free-text box labeled "Which Claude model?" Answers for the new workout-plan writer include "balanced", "sonnet", "cheapest sonnet" and "latest sonnet". The developer triaging them expected "cheapest" to point to some older release.

All four answers resolve to one model on the Claude API: Claude Sonnet 5.6, model ID `claude-sonnet-5-6`. It is the target for an unversioned "sonnet", for a "balanced" model, and for any attribute phrasing of Sonnet, where an adjective such as "cheapest", "newest" or "latest" stands in place of a version number. A request that names a version, such as "sonnet 5.5", gets that version's own ID (`claude-sonnet-5-5`). The triage script in Python:

```python
SONNET_PHRASES = ["sonnet", "balanced", "cheapest sonnet",
                  "newest sonnet", "latest sonnet"]
RESOLVE = {p: "claude-sonnet-5-6" for p in SONNET_PHRASES}
```